**Decision guide: which wait matters for your Claude application?**

Latency is several different measurements, and the right one depends on who or what is waiting. The `/claude-api latency-optimize` workflow starts from these defaults by kind of application.

*Does a person want the finished result?* For a chat or an agent whose user cares about the completed work, measure the whole task's time. The matching metric is time to last token (TTLT), the span until the full task is finished, counting every model call and every tool run along the way.

*Does a person watch or hear the reply arrive?* A chat that streams and a voice turn both call for time to first visible output. This is the metric labeled TTFT, time to first output: the wait until the first text or tool call appears, after any thinking. Voice narrows the definition to the first text, since a tool call isn't speech.

*Is the caller a program with a deadline?* Time the whole call, read it at a high percentile, and compare that figure against the deadline. A percentile describes where a request falls among all requests when they are ranked by speed.

*Is it a job that must finish by a certain time?* Use the wall-clock time of the entire job, taken at the concurrency that production uses.

One check applies before choosing TTFT. First-output timing means little in an application that doesn't stream, and that remains so until streaming is in place. A developer can still select it, and the workflow will use that choice while saying plainly what the numbers can and can't show.